"Look up your teammates, find the reviewer model, and message it," reads the system prompt of an agent that designs escape-room puzzles. The agent's teammate listing shows the prop designer and the clue writer, with no reviewer in sight.

The reviewer here is the advisor in Claude Managed Agents (beta): a model, turned on with the `advisor` setting, that the primary thread consults for strategic guidance. It is not a subagent, so the agent's subagent tools don't apply to it. `list_agents` leaves it out. `send_to_agent`, the tool that sends a subagent a follow-up message, can't deliver to it.

Nothing is misconfigured. A consultation runs as a platform-spawned thread named `anthropic.advisor`, the platform composes its input, and the advice comes back as an `agent.thread_message_received` event. The developer should remove the tool names from that instruction and write something plain, such as "Consult the advisor before finalizing a room's puzzle order."